A senior developer at a game studio was asked to change the rules that Claude Code follows for the whole company. He opened the claude.ai console, found the right page, and saw a message saying he doesn't have access.

The page he needs is **Organization settings > Claude Code > Managed settings**, at https://claude.ai/admin-settings/claude-code. It is where server-managed settings are configured, meaning the Claude Code configuration that Anthropic's servers deliver to an organization's clients. Viewing and editing it takes the Owner or Primary Owner role. In a Team or Enterprise organization, anyone who is told they lack access to that page has to ask an Owner or Primary Owner to make the change. The developer can write out the JSON he wants and hand it to a colleague who holds one of those roles, who then enters and saves it.